**Switching a conversation from Claude Haiku 4.5 to Claude Haiku 5.5**

The switch from Claude Haiku 4.5 to Claude Haiku 5.5 in the middle of a conversation keeps the conversation's reasoning. It follows the rule for any router or fallback, meaning code that moves a Messages API conversation from one model to another: continue sending the whole history after the move. Other model pairs can treat reasoning differently and should be checked separately.